To learn how much control people keep over an AI system, an impact assessment can probe four points: whether an action follows from the output automatically or waits on a human decision, how frequently a reviewer really alters what the AI produced, whether affected people can appeal or obtain a correction, and whether someone is named as accountable owner. Claude is directed to raise these four during intake by `aia-generation`, the AI impact assessment skill in the AI Governance plugin of Anthropic's claude-for-legal repository.